An Education, Enterprise or Partner account on Zoom falls under the same API rate-limit tier as a Business account. A developer checking which column of Zoom's limit tables applies to any of these four account types would read neither Free nor Pro. The Zoom plugin's rate-limits reference, in Anthropic's knowledge-work-plugins repository, groups them all under the tier named Business+.